Two weeks into a Claude Enterprise rollout, Dev, the IT program lead at an architecture practice, sees that the project coordinators tried Claude once and drifted away. Their complaint is consistent: Claude knows nothing about their projects unless they feed it files by hand. Dev has time for one change this week and wants it to count.

Turning on a first connector for that group is a strong candidate. A connector gives Claude access to another application, for instance the drive where the coordinators keep their project documents. Enabling a group's first one is among the higher-leverage moves in a Claude Enterprise rollout, because a team that connects a tool early works with live context from day one, and that can drive early adoption. Dev should weigh the other side too: the same reach carries risk, which is why connector access passes through three separate gates.